**Q: I'm new to agent view in Claude Code. When I'm attached to a background session and the `/btw` overlay is still answering, can I leave with the left arrow, or must I wait?**

You can leave, provided you are on Claude Code v2.1.257 or later. Attaching means entering a background session's full conversation from agent view (`claude agents`, in research preview), and detaching means leaving it while it keeps running.

Version 2.1.257 made `←` detach from an attached session while the `/btw` overlay is open, even in the middle of an answer. The overlay reopens the next time you attach to that session. Before v2.1.257, `←` didn't detach while the overlay was open, which explains an arrow key that seems dead there on an older build.